**I keep switching tabs to look up people's work emails while I'm chatting with Claude. Is there anything that brings that into the chat itself?**

RocketReach is built for that. It is a connector listed in the Claude marketplace, meaning an outside service you add to Claude so its data can be reached from a conversation. With RocketReach added, you can find verified work emails, phone numbers and company data without leaving the conversation with Claude. The marketplace listing carries the tagline "Verified work emails and phones from 700M+ contacts" and has an "Add to Claude" button for setting it up.